**Q: So people who use one of our features stick around longer, and my team is excited. How is Claude meant to handle a finding like that in the Data Analyst plugin?**

Cautiously, because correlation is not causation. The statistical-analysis skill in Anthropic's Data Analyst plugin tells Claude to consider three alternatives explicitly. Reverse causation means B may cause A rather than A causing B. A confounding variable is some C that causes both A and B. Coincidence matters because, with enough variables, spurious correlations are inevitable. In the skill's illustration, you can say "Users who use feature X have 30% higher retention". Without more evidence, you cannot say "Feature X causes 30% higher retention".